A grade without explanation can be discouraging for students in the settings where one Indian education nonprofit works. Its practice assessment system therefore returns two specific things: a concrete account of the missed concept and clear guidance on what to study next. Claude generates this feedback inside Pratham's Anytime Testing Machine, as described in the Claude customer case study about Pratham.